When a plugin changes its name in a marketplace, a Claude Code user's settings can be brought up to date with no manual editing. Release 2.1.193, dated June 25, 2026, made Claude Code update the settings to the new plugin name on its own. It does this by automatically following what the marketplace publishes as its `renames` map.